The word "updated" is restricted by the command-center rules of the Claude for Manufacturing plugin. A skill may say it updated a dashboard only when the publish call returned a URL in that same run. In every other case the page was offered in the conversation, and the skill has to say so, since a plant person who believes a false "updated" claim will stop checking. The dashboard also stays private until the user shares it. No skill shares it, and none says it is shared.